Looking for savings, a procurement analyst named Ingrid spots the most expensive skill in her report and drafts a memo: remove it, and the company saves that whole amount. The numbers do not support that conclusion.

Her report uses the Claude API's Get Skill Usage endpoint, `GET /v1/organizations/analytics/skills`, which is open to Claude Enterprise organizations through an API key with the `read:analytics` scope. Its two monetary fields are `estimated_overage_spend`, an estimate of overage spend allocated to the skill, and `attributed_list_price`, the list-price value of attributed requests. Both measure the requests or messages that involved the skill. Neither is the skill's incremental cost, because the same request would still have cost something without the skill active. Ingrid can report how much spend or value ran through work involving the skill, but not how much the skill added.